**Compliance API chat endpoints: wider coverage**

The chat endpoints of the Compliance API began returning an additional set of conversations on October 8, 2026: chats from the unified Claude experience. This coverage launched in beta and applied to Claude Enterprise organizations. No separate credential was introduced for it, since an organization calls the endpoints with the Compliance Access Key it already has.